**Q: `OOMKilled` on a Binder Gauntlet predictor job. So the GPU ran out of memory?**

No, that status points to host memory. The Binder Gauntlet cluster troubleshooting table (anthropics/life-sciences) gives the likely cause of `OOMKilled` as the container hitting its memory limit, which is not GPU memory. The fix is to raise that limit, and the table notes that alignment-based and diffusion-based predictors need more.

Running out of GPU memory looks different: it shows up in the job's log instead. For that case the advice is to use smaller batches or to run one predictor per job.